Setting a personal goal for using Claude and understanding how a course can help reach it takes roughly 5 minutes on Claude Academy. The lesson that covers these two aims contains a welcome video from Anthropic's education team that runs 3 minutes. It is called Orientation and belongs to Claude 101, the course on collaborating with Claude, Anthropic's AI assistant.